A florist is impatient to see her cash outlook before wedding season, but several of last month's expenses still have no category. The close-month skill in Anthropic's small-business plugin places a hard gate between closing the books and forecasting: Claude is told not to start the forecast until the owner has signed off on the close, and to say plainly what is waiting. The skill's example reads: "Books are closed for April — USD 3,200 in variances resolved, two receipts still missing. Ready to refresh your cash forecast off these closed numbers?" If flagged items are still open, Claude is told to name them and ask whether to forecast anyway. The reasoning is that a forecast built on uncategorized transactions is built on a guess, and the owner deserves to know which kind of forecast she is getting.